Chained builder calls describe a Claude Platform request in Java: `.model(...)` chooses Claude Opus 5.6, `.maxTokens(1024)` sets the token value, `.addUserMessage(...)` supplies the prompt, and `.build()` finishes it. The Messages API reply is then read with the method `message.content()`.

```java
import com.anthropic.client.okhttp.AnthropicOkHttpClient;
import com.anthropic.models.messages.MessageCreateParams;
import com.anthropic.models.messages.Model;

static void main() {
    var client = AnthropicOkHttpClient.fromEnv();
    var message = client.messages().create(MessageCreateParams.builder()
        .model(Model.CLAUDE_OPUS_5_6)
        .maxTokens(1024)
        .addUserMessage("List three uses for a paperclip")
        .build());
    IO.println(message.content());
}
```

Everything imported here comes from the Anthropic Java SDK on Maven Central, declared as `implementation("com.anthropic:anthropic-java:3.27.0")`.